**Q: Beyond events and transcripts, can the Claude Compliance API tell me who's in our Enterprise tenant and how each org is configured?**

It can. For Claude Enterprise organizations, the Compliance API enumerates linked organizations, members, roles, and directory groups, and it reads each organization's effective settings, meaning the settings in force there. These endpoints require a Compliance Access Key with the relevant scope. When the key covers the parent organization, the directory endpoints return data from every linked organization, whether claude.ai or Claude Console. You can also use the Compliance API to get changes on the Security posture page into your SIEM and other security tools.